**Where Claude Code 2.1.329 reports what is happening**

Release 2.1.329 of Claude Code added or changed messages in five places. This reference is arranged by where each one appears.

**The trust dialog.** A new warning tells the user where a folder's hooks are declared.

**The conversation.** Claude Desktop and other non-interactive hosts show a warning here when hooks in managed settings fail to load.

**A server's page in `/mcp`.** When a remote HTTP MCP server refuses the connection, the "Server message" row displays that server's JSON-RPC error message.

**The `/status` screen.** The "Marketplace auto-update" row lists managed marketplaces that receive no automatic updates and explains why.

**VS Code.** After the trust prompt is declined, a line appears above the message box. It offers Review trust, which reopens the prompt with no need to reload the window. Command output was changed to render hidden characters, and control sequences other than plain colors, as symbols. This has a known side effect: text in Persian, Khmer, Lao, Sinhala and Malayalam can look broken or out of order. Permission prompts changed in handling as well, with Down stopping on the last item where it previously wrapped around to Yes.